**Which permission policy should the built-in toolset get in Claude Managed Agents? I'm writing a template that our whole team will copy.**

Use `auto`. The recommended baseline for `agent_toolset_20260401`, the prebuilt Claude Agent toolset, has three parts: the prebuilt tools enabled, `web_fetch` and `web_search` disabled, and `auto` as the toolset's permission policy. Setting the policy in `default_config` applies it to all tools:

```json
{
  "tools": [
    {
      "type": "agent_toolset_20260401",
      "default_config": { "enabled": true, "permission_policy": { "type": "auto" } },
      "configs": [
        { "name": "web_fetch", "enabled": false },
        { "name": "web_search", "enabled": false }
      ]
    }
  ]
}
```

Teammates who copy the template should turn a web tool on only when their particular job requires it.